Where should a Bedrock developer look for the steps to give a Claude agent memory that survives between sessions? The feature is Claude Managed Agents memory stores, which Amazon Bedrock supports for all models with beta status. Its Bedrock form relies on memory tools that the service operates, not on a sandbox-mounted directory, and it takes the beta header `managed-agents-2026-04-01`. The place to find the setup procedure is AWS's documentation.